Data scientist Mei has signed in to Claude Enterprise, but one team she supports still works through the company's cloud provider. She wants to go back for the afternoon without losing what she did this morning.

Claude Desktop allows this when IT kept the cloud provider available during the migration. Mei chooses **Log out** from the account menu, quits Claude, and opens it again. Whenever Claude starts while she is logged out of Claude Enterprise, it opens with the cloud provider. If Claude asks, she signs in to the cloud provider again.

Her morning's work is kept in Claude Enterprise for when she returns. It stays there and doesn't appear in Claude (third-party), the name for the app on the cloud provider. If IT had moved everyone to Claude Enterprise, this switch wouldn't be available.